The stakeholder-update skill in Anthropic's Product Management plugin specifies separate content for partner and customer updates. A cross-functional partner update covers what is coming that affects the partners, what is needed from them with deadlines, decisions that impact their team, and areas open for input. A customer update covers what is new, framed as benefits, what is coming soon, known issues with workarounds, and how to provide feedback. The customer version uses no internal jargon.